**The backup restore procedure, cut short on purpose**

The "Restore a database backup" procedure for self-hosted Claude Managed Agents is followed only partway when agents have to stay paused. Stop ahead of its step called "Start the old server". From there, start the servers by themselves and leave sandboxes off. One prerequisite applies if the encryption key was rotated after the backup was taken: give the server both keys before starting it.